**Q: While working with Claude Tag in a Slack thread, we figured out better instructions for one of our skills. Can I just tell Claude to publish the new version right there?**

No. Claude can't publish a new version of a skill from within a thread. A skill is a set of reusable instructions for working with a tool or following a process, and updating it to a new version is done in admin settings. Take the improved wording from your thread and have the update made there rather than asking Claude to push it out from Slack.